**Claiming self-hosted sessions from your own code**

A developer running one sandbox per session in Claude Managed Agents (beta) may want application code to claim work and start each sandbox, instead of having `ant beta:worker poll --on-work` call a script. The Python, TypeScript, and Go SDKs include a poller for this. The work is split in two: the SDK watches the queue and hands over every session it claims, and your code starts the sandbox. Call `work.poller()` in Python, construct `new WorkPoller()` in TypeScript, or call `environments.NewWorkPoller()` in Go.